`limit` is the query parameter that controls page size on List Invites (`GET /v1/organizations/invites`), an endpoint of the Claude API's beta organization API. It is an optional number giving how many invites one page contains. The default is `20`, the minimum is `1` and the maximum is `1000`. This call asks for pages of 100 invites:

```bash
curl "https://api.anthropic.com/v1/organizations/invites?limit=100" \
    -H 'anthropic-version: 2026-10-21' \
    -H "Authorization: Bearer $ANTHROPIC_API_KEY"
```